A reverse-engineering notebook app on the Claude API has a customer whose company Anthropic already approved for a program. The customer wants that access to carry over to work done in the app, and the developer considers asking for the customer's own API key.

Claude Platform has a linking flow for this. The app identifies each end customer to Anthropic with a user profile. The developer creates an enrollment link for that profile and hands it to the customer. The customer opens the link and connects the user profile to their own Anthropic organization in the Verification Portal, which is also where organizations apply to programs. On some cloud platforms one more step applies: a developer who sends user profile IDs to Claude Models on Google Cloud (Google managed) or Amazon Bedrock also has to link their cloud accounts.